**Porting a bounded list from JSON Schema to Ruby**

*In raw JSON Schema, I'm used to item counts sitting right beside the array type. So in the Claude Ruby SDK I expected the bounds to be arguments of `Anthropic::ArrayOf`. Correct?*

That expectation is the usual trap. In a structured outputs model (an `Anthropic::BaseModel` subclass that describes Claude's JSON response), `Anthropic::ArrayOf[T]` takes the element type. The array-level constraints `min_items:` and `max_items:` are passed to the field declaration, meaning the `required` or `optional` call.

```ruby
class FamousNumber < Anthropic::BaseModel
  required :value, Float
end

class Output < Anthropic::BaseModel
  required :numbers, Anthropic::ArrayOf[FamousNumber], min_items: 3, max_items: 5
end
```

Read that line as a field name, then a type, then keywords. The bracket closes after `FamousNumber`, and both bounds follow it. An `optional` field places the keywords the same way.